**`overageEnabled` on `SDKRateLimitEvent` (TypeScript Agent SDK)**

`overageEnabled` is an optional boolean in the `rate_limit_info` object of `SDKRateLimitEvent`, the rate-limit message of the Claude Agent SDK for TypeScript. It applies to a warning about a plan usage limit, where `status` is `"allowed_warning"`, and it reports whether the account has usage credits turned on. The field requires Claude Code v2.1.295 or later.

```typescript
if (
  message.type === "rate_limit_event" &&
  message.rate_limit_info.status === "allowed_warning"
) {
  console.log(message.rate_limit_info.overageEnabled);
}
```